**Meeting type values and time format for Zoom requests**

The values 1, 2, 3, or 8 are the ones to use for a meeting type in a Zoom REST API request, and `yyyy-MM-ddTHH:mm:ssZ` is the format to use for a start time. So says the common-errors reference of the Zoom plugin in Anthropic's knowledge-work-plugins repository. An invalid meeting type triggers an "Invalid field" error on `type`, while a wrongly formatted time triggers one on `start_time`.